**Briefing: what PayPal, HubSpot and Gmail each do in the ticket-deflector refund example**

The refund-request example of the ticket-deflector skill, part of Anthropic's Small Business plugin, uses three outside tools. Once the owner has forwarded the customer's email, the order of work is a PayPal lookup, a HubSpot lookup, a draft for review, the owner's approval of that draft, a separate refund approval, sending and logging, and a short report. All names and figures in the example are sample data.

**PayPal appears twice.** Before any drafting, Claude searches it for the transaction matching the customer's email address. One match comes back: ID PP-3847-XXXX, amount USD 64.00, date 2026-03-28, status Completed, and "Refund issued: No". Later, after the owner grants the refund approval, PayPal is where the refund is issued.

**HubSpot also appears twice.** It is first read for context about the customer. The contact record shows the lifecycle stage Customer, 2 prior orders and the note "Returning customer — sent holiday promo Dec 2025." Near the end it is written to: after the reply has gone out, a note is logged on the same contact. That note opens with "Ticket Deflector" and the date. It then records the problem that the customer reported, the refund amount issued via PayPal along with the transaction ID, and the fact that the reply was sent by email.

**Gmail appears once.** It carries the approved reply to the customer, in the same step as the HubSpot note and after both of the owner's approvals.